Each Monday, Ravi, a game developer, returns to his project unsure what he left uncommitted on Friday. He would like one Claude Code shortcut that looks at the state of his repository and suggests what to do next.

The git operations pattern in the command-development skill of Anthropic's plugin-dev plugin is built for repository status and commit analysis. The slash command file looks like this:

```markdown
---
allowed-tools: Bash(git:*)
---

!`git status`
Analyze and suggest...
```

The frontmatter line `allowed-tools: Bash(git:*)` names git commands run through Bash as the allowed tool. In the body, an exclamation mark followed by a command in backticks is the bash execution syntax, which embeds the output of `git status` ahead of the instruction to Claude. Ravi completes the last line with what he wants suggested and saves the file in `.claude/commands/`.